**Q: Install steps for Claude for Healthcare?**

Two commands, run in this order:

```bash
/plugin marketplace add anthropics/healthcare
/plugin install healthcare@healthcare
```

The first command adds the anthropics/healthcare GitHub repository as a plugin marketplace. The second installs the plugin, which is identified as `healthcare@healthcare`. These two lines make up the whole Quick Start in the repository's README. Because Claude for Healthcare is packaged as one plugin, this single install covers its skills for payer, provider, pharma and general engineering work, along with its connected MCP (Model Context Protocol) servers.